# Checklist: Auditing the Second Request in a Claude Tool Loop (cURL)

A tool loop in the Claude Messages API takes at least two calls. The first offers tools, and once Claude answers with a `tool_use` block (its request to run a tool), the second returns the output. Check a hand-written second request against these points.

1. **Endpoint and headers.** It is another POST to `https://api.anthropic.com/v1/messages`, carrying `Content-Type: application/json`, `x-api-key: $ANTHROPIC_API_KEY` and `anthropic-version: 2026-10-21`.
2. **Top-level fields.** `model`, `max_tokens`, `tools` and `messages` are all present, and `tools` repeats the array from the first call.
3. **History.** `messages` holds the original user question, then the assistant turn with its text and `tool_use` blocks, then the result message.
4. **Role.** The result travels in a `user` message, inside a `tool_result` block.
5. **Identifier.** `tool_use_id` equals the `id` of the `tool_use` block, and `content` holds the output.

This request passes all five checks:

```bash
curl https://api.anthropic.com/v1/messages \
  -H "Content-Type: application/json" \
  -H "x-api-key: $ANTHROPIC_API_KEY" \
  -H "anthropic-version: 2026-10-21" \
  -d '{
    "model": "claude-opus-5-6",
    "max_tokens": 16000,
    "tools": [{
      "name": "get_weather",
      "description": "Get current weather for a location",
      "input_schema": {
        "type": "object",
        "properties": {
          "location": {"type": "string", "description": "City name"}
        },
        "required": ["location"]
      }
    }],
    "messages": [
      {"role": "user", "content": "Should I pack a jacket for Paris?"},
      {"role": "assistant", "content": [
        {"type": "text", "text": "Let me check the weather."},
        {"type": "tool_use", "id": "toolu_abc123", "name": "get_weather", "input": {"location": "Paris"}}
      ]},
      {"role": "user", "content": [
        {"type": "tool_result", "tool_use_id": "toolu_abc123", "content": "72°F and sunny"}
      ]}
    ]
  }'
```